# Worked example: from tool definition to answer with the TypeScript Claude Agent SDK

The goal is a small agent that converts kilometers to miles through a custom tool, meaning a function that the application supplies for Claude to call.

Start with the definition. `tool()` receives a name, a description, a Zod schema for the input and a handler, in that order. When the handler is asked for a pair it cannot convert, it returns an explanatory text block plus `isError: true`, which lets Claude report the problem to the user and keeps the failure from passing as a normal result.

```typescript
import { tool, createSdkMcpServer, query } from "@anthropic-ai/claude-agent-sdk";
import { z } from "zod";

const convert = tool(
  "convert_units",
  "Convert a value from one unit to another",
  { from_unit: z.string(), to_unit: z.string(), value: z.number() },
  async (args) => {
    if (`${args.from_unit}_to_${args.to_unit}` !== "kilometers_to_miles") {
      return {
        content: [
          { type: "text", text: `Unsupported conversion: ${args.from_unit} to ${args.to_unit}` }
        ],
        isError: true
      };
    }
    return { content: [{ type: "text", text: (args.value * 0.621371).toFixed(4) }] };
  }
);

const converterServer = createSdkMcpServer({
  name: "converter",
  version: "1.0.0",
  tools: [convert]
});

for await (const message of query({
  prompt: "Convert 100 kilometers to miles.",
  options: {
    mcpServers: { converter: converterServer },
    allowedTools: ["mcp__converter__convert_units"]
  }
})) {
  if (message.type === "result" && message.subtype === "success") {
    console.log(message.result);
  }
}
```

Next comes packaging. `createSdkMcpServer` places the tool in an in-process MCP server named `converter`, version `1.0.0`.

The last step hands that server to `query` through `options.mcpServers` and reads the messages with `for await`. Listing `mcp__converter__convert_units` in `allowedTools` pre-approves the `convert_units` tool on the `converter` server; Python uses the same string in `allowed_tools`. For a value of 100, the handler's text block reads `62.1371`.